`{ deny: 'the reason' }` is the return value that turns a stub into a failure in a Claude Code mod test. It applies to calls whose stub, the hook answering for Claude Code, normally returns `{ value }`, and it makes the call reject inside the mod. Three calls are exceptions and don't reject: `ui.toast`, `ui.log`, and `ui.status`. Throwing from the stub is no substitute, because a stub that throws is skipped.

```typescript
on('fs.read', () => ({ deny: 'the reason' }))
```